A sector analyst opens a biotech company's leadership page and finds eleven names. He cannot profile them all and needs a rule for choosing.

Step 3, Management Research, of the company research workflow in the initiating-coverage skill narrows the field to 3-4 key executives. Anthropic publishes the skill in its GitHub repository anthropics/financial-services. The CEO and the CFO are always required. The step also lists two additional leaders, taken from the COO, the CTO or other C-suite officers.

Each chosen executive is researched in the same four ways: find the LinkedIn profile, review the DEF 14A (the company's proxy statement) for background, search for press interviews, and note tenure at the company. The analyst starts with the chief executive and finance chief, then selects the additional officers from the remaining nine names.